After a failed attempt to connect a Google Cloud Storage bucket to a Claude workspace, the on-call engineer for a ski-resort concierge app traces the cause to a default key that someone replaced last month. The instinct is to restore the original by hand and disable the stray key.

Customer-owned storage for Enterprise Frontier Safeguards (beta) has a defined way back, because the setup file is what sets the bucket's default key:

1. Apply the setup again from the same folder, with the same values.
2. Check that the plan destroys nothing.
3. Send the Admin API attach request again.

The stray key must stay enabled. Objects written while it was the default remain encrypted with it, and setting the default back doesn't change that. If the original key can't be set back, the engineer should contact the Anthropic account team.